**Where a Slack task for `@Claude` runs**

When someone mentions `@Claude` in Slack and hands it a task, the work happens away from that person's computer, inside a sandbox whose configuration belongs to their organization. The infrastructure behind it also powers Claude Code on the web, and the engine doing the work is the one Claude Code uses. The product that joins Slack to this engine and sandbox is Claude Tag.